Credentials for Claude Managed Agents (beta), the harness in which Claude runs as an autonomous agent, can come from either of two places. Claude API credentials work, and so do credentials for a cloud platform that offers Managed Agents. One of the two kinds is sufficient. Authentication is only part of the setup, since each request to a Managed Agents endpoint must also include a beta header. Using cloud or self-hosted sandboxes further requires an organization without HIPAA readiness enabled.